**Worked example: planning on-demand compaction for three Claude workloads**

A team runs three workloads and wants each to use on-demand compaction, the beta Messages API feature that returns a summary of the conversation when a request includes the `compaction` parameter. It can deploy on Claude Models on Google Cloud (Anthropic managed) or on Microsoft Foundry (hosted on Azure).

The team starts by writing down what each platform supports. Google Cloud (Anthropic managed) covers Claude Fable 5.2, Mythos 5.2, Fable 5.1, Mythos 5.1, Fable 5, Mythos 5, Opus 5.6, Opus 5.5, Opus 5, Opus 4.8, Opus 4.7, Opus 4.6, Sonnet 5.6, Sonnet 5.5, Sonnet 5, Sonnet 4.6 and Haiku 5.5. Foundry hosted on Azure covers seven of those: Opus 5.5, Opus 5, Opus 4.8, Sonnet 5.6, Sonnet 5.5, Sonnet 5 and Haiku 5.5.

**Workload A, a support chat on Claude Haiku 5.5.** The model is on both lists, so either platform can host it.

**Workload B, a coding agent on Claude Fable 5.2.** Only the Google Cloud list includes it. Azure-hosted Foundry names no Fable model for this feature, so the agent goes to Google Cloud.

**Workload C, a research assistant on Claude Sonnet 4.6.** Google Cloud (Anthropic managed) supports it. For Azure-hosted Foundry, the team would need a listed model such as Claude Sonnet 5.

One requirement is common to all three. Because the feature has not yet joined the standard API, requests opt in through a beta header, the mechanism that grants early access to experimental features and new model capabilities. For on-demand compaction that header is `compact-2026-09-04`.